**Our Claude app hits the prompt cache on most of its input. My spreadsheet prices all input tokens the same. Close enough?**

At a high cache rate, it isn't. The Claude API bills cached input below the fresh-input price, so flat accounting (one price for all input) and cache-adjusted accounting (cache reads at their own rate) pull apart quickly as more input comes from cache. The price of a cache read differs by model, so look up the rate for each model you're considering and don't apply one multiplier everywhere. Responses report cache reads in `cache_read_input_tokens`.

That spreadsheet has a second use. Run the rate-card arithmetic for each candidate configuration before spending anything, since paper calculation can exclude whole configurations from a cost-reduction search with zero eval runs.